**Lifetime of the Kubernetes migration log**

The migration log records the database schema change that runs before self-hosted Claude Managed Agents servers start. On Kubernetes it may vanish once the migration's Job stops retrying. For both upgrades and rollbacks, the time to read it is while `helm upgrade` is still waiting:

```bash
kubectl -n cma-server logs job/$server-migrate
```

Here `$server` is the name of the server's Deployment. If an upgrade failed and the log is already gone, run `helm upgrade` again and read the log during that wait.